`--keep` and `--jobs N` are two flags of `pnpm test:ecosystem`, the ecosystem test command of the Anthropic SDK for TypeScript. Each test project runs from a temp copy placed next to a copy of `.pack/`, the directory holding the packed SDK tarball, so nothing resolves from the repo's `node_modules`. `--keep` keeps those temp copies, although failed projects are always kept regardless of the flag. `--jobs N` runs projects in parallel.